`setExternalVideoSource` runs before `Join` in the video bot example of the Zoom plugin's Windows Meeting SDK guide. The bot's `JoinMeeting()` function creates the meeting service, builds its custom video source (a virtual camera), gets the helper from `GetRawdataVideoSourceHelper()`, and registers the source. The join call comes only after that.

```cpp
CreateMeetingService(&meetingService);

// Create video source BEFORE joining
videoSource = new ZoomSDKVideoSource("Big_Buck_Bunny.mp4");
IZoomSDKVideoSourceHelper* helper = GetRawdataVideoSourceHelper();
helper->setExternalVideoSource(videoSource);

// ... configure joinParam ...
meetingService->Join(joinParam);
```